A warehouse app lets staff adjust stock counts by chatting with Claude. Its handler takes whatever arguments arrive and writes them straight to the inventory database, and the developer wonders whether a check belongs in between.

It does. With Claude API tool use, an application should always validate tool inputs before executing the tool. A tool input is the set of arguments Claude produces for a call, and the tool's `input_schema` describes their expected shape. For the warehouse handler, validation means confirming that the item code exists and the quantity is a sensible number before any write happens.

The check matters even more for streaming requests that set `eager_input_streaming: true` on a tool. By default the Claude API buffers and validates each tool-input parameter before emitting any `input_json_delta` event for it. That setting turns off the buffering for that tool, which changes both the timing and the validation guarantee.